**`settings.read` hook, Claude Code mod: how do I know if the read is for one source or the merged settings?**

Look at `e.source`. It's a string naming the single source a mod asked for. If a mod calls `$.settings.read({ source: 'policy' })`, your hook sees that source in `e.source`, and `e.layers` (the array of `{ source, settings }` objects, which needs Claude Code v2.1.304 or later) contains that layer alone.

When Claude Code or a mod reads the merged settings, `e.source` is absent. That makes it a simple test for leaving single-source reads untouched:

```javascript
on('settings.read', async ($, e, next) => {
  const read = await next(e)
  if (e.source || !read.value) return read
  return { value: { ...read.value, spinnerTipsEnabled: false } }
})
```